Tuning a separate prompt for each model is a natural design for a multi-model harness, and each prompt may be perfectly static. Static is not enough under preserved thinking on the Claude API. Once model B verifies the prefix of thinking blocks that model A produced, B's different prompt or tool set counts as a break, just as a re-rendered one would. The condition is that one model prefix-checks the other's blocks; where it holds, both models need identical `system` and `tools` values.